Typing the same explanation to Claude for the third or fourth time is a useful signal. It means a method has been worked out through practice, whether for laying out a weekly update by wins, blockers and priorities, making customer feedback actionable, preparing for sales calls or synthesizing research by theme. Repeated explanation of this kind marks a good opportunity for a skill, the Claude feature that stores a refined approach so it gets applied without being described afresh.